**When to refuse workload authorization grants**

Workload authorization grants, the JWTs that a self-hosted Claude Managed Agents deployment trades for access tokens, shouldn't be accepted in two situations. One is an authorization server that can't make one of the required checks, with Keycloak under its dedicated setup as the single exception. The other is an authorization server or MCP server that serves several tenants. In either case, the deployment's operator first asks their Anthropic account team.